**Q: Which Claude Agent SDK versions keep reusing my original `append` or custom prompt when I resume a session?**

That behavior is system prompt recording, where Claude Code records the prompt on a session's first request and reuses it until the session is compacted. Recording an `append` or custom prompt by default requires Claude Code v2.1.265 or later. The TypeScript Agent SDK bundles that from v0.3.265, and the Python Agent SDK from v0.2.153.

Two exceptions apply. Before Claude Code v2.1.268, sessions that don't fetch feature flags, including those on Amazon Bedrock, Google Cloud's Agent Platform, and Microsoft Foundry, rebuilt the prompt on every request. In bare mode outside cloud sessions, recording stays off unless you set `snapshot: true`.